**`daemon.lock` on Windows (Claude Code v2.1.257)**

`daemon.lock`, located at `~/.claude/daemon.lock`, is a lock file that records a process ID and could block Claude Code's background service from starting on Windows. Version 2.1.257 made the start replace a stale lock in two cases: when it was written before the machine last booted, or when its recorded process ID had come to belong to a different process. Previously such a lock caused every start to fail with `exited before it became reachable` until the user deleted the file. The service supports background sessions in agent view, which is in research preview.